Deshawn's hook script logs each tool call Claude Code makes, and his observability backend holds traces and events for the same sessions. He has been matching the three by timestamp, which breaks whenever calls land close together.

The reliable join key is `tool_use_id`. In Claude Code's OpenTelemetry traces (beta), the `claude_code.tool` span carries this attribute, which holds the id of the model's `tool_use` block. For a call made from code in Code Mode, it holds an ID that Claude Code generates instead. The identical value appears as `tool_use_id` on `tool_result` events, on `tool_decision` events and in hook payloads, so Deshawn can join span, events and hook log on one field. If his tooling follows the OpenTelemetry GenAI semantic convention, `gen_ai.tool.call.id` holds the same value. The `claude_code.tool.execution` span carries both attributes as well.